**Limits of the floor view**

The floor view in the Claude for Manufacturing plugin's `daily-production-report` skill, a schematic of the plant floor with machine figures on it, has three stated limits. It is not live: it reflects the state at the last export and says so. It is not to scale, since machine positions are approximate. It also does not take the place of the OEE (overall equipment effectiveness) table, which remains beneath the schematic and gives the three components for every asset.